**Three policy types for running MCP tools**

Permission to execute an MCP tool in the beta Claude Managed Agents API is governed by one of three policy types. They are `BetaManagedAgentsAutoPolicy`, `BetaManagedAgentsAlwaysAskPolicy` and `BetaManagedAgentsAlwaysAllowPolicy`. Whichever type is chosen goes in the field named `permission_policy`. In the parameter objects `BetaManagedAgentsMCPToolConfigParams` and `BetaManagedAgentsMCPToolsetDefaultConfigParams`, that field is optional and also accepts null.

```
permission_policy: optional BetaManagedAgentsAlwaysAllowPolicy
  or BetaManagedAgentsAlwaysAskPolicy
  or BetaManagedAgentsAutoPolicy or null
```